**Q: I set a Bedrock guardrail in `gateway.yaml`, so all traffic through our Claude apps gateway is screened now, including the Anthropic upstream we also have listed. Right?**

That's not the case. An Amazon Bedrock guardrail configured in the Claude apps gateway covers Bedrock upstreams only. When the gateway sends a request to another provider in `upstreams`, such as your `provider: anthropic` entry, the request goes without the guardrail.

One provider is handled differently: if the other provider is `mantle`, the gateway refuses to start. Among the `bedrock` upstreams themselves, the `guardrail` block has to be on all of them or none. The block requires Claude Code v2.1.281 or later on the gateway server.